When an expert reviewer needs to see a live camera feed from an iOS device, the Zoom plugin for Claude has a Zoom Video SDK scenario for it. The camera streams to the reviewer in real time, and the app can, optionally, attach metadata tags to key media events. The plugin, a partner-built entry in Anthropic's knowledge-work-plugins GitHub repository, titles this scenario "mobile field diagnostics."